**Briefing for new developers of the Anthropic Terraform provider**

The Anthropic Terraform provider, in public beta, lets Terraform manage an Anthropic organization and Claude Managed Agents resources as code. This briefing covers the tools, tests, local runs and reporting channels for its repository, anthropics/terraform-provider-anthropic.

**Tools.** Two things must be installed: Go and the Terraform CLI. The lowest supported Go version is recorded in the repository itself, as the `go` directive in `go.mod`.

**Tests.** Running `scripts/test` executes the schema and unit tests. It deliberately omits acceptance tests by default, since those interact with real resources in the cloud and could incur fees.

**Local runs.** Trying your own build takes two pieces. The first is the provider binary:

```sh
$ scripts/build-provider
```

The second is a `~/.terraformrc` file, edited or newly created, whose `provider_installation` block maps the provider address `anthropics/anthropic` to the checkout's path under `dev_overrides` and also contains `direct {}`:

```hcl
  provider_installation {
    dev_overrides {
      "anthropics/anthropic" = "/local/path/to/this/repo"
    }
    direct {}
  }
```

Terraform then uses the repository checkout, and `terraform init` is skipped.

**Reporting.** Problems go in a GitHub issue and questions go in a GitHub discussion. A bug report should contain five things: steps to reproduce, expected behavior, actual behavior, environment details, and any relevant logs or error messages.